**Dropped effort a level, spot check looked fine. Deploy?**

*I lowered effort from `high` to `medium` with adaptive thinking on the Claude API and tried three prompts by hand. They came back faster. Good enough?*

Measure first. Under adaptive thinking, Claude decides per request whether to think and how much, so three prompts show only a small part of the effect. Take one set of requests and run it twice, once with the change and once without it. Then compare four things between the runs:

1. How often Claude thinks
2. Output tokens
3. Latency
4. Answer quality

Your spot check covered latency only. The `thinking_tokens` value under `usage.output_tokens_details` in each response shows how much Claude thought. The same with-and-without comparison applies to any adaptive thinking change before it ships, including new prompt wording.